`tax-and-capital-gains-analysis` is a skill in the BlackRock Advisor Center plugin, which is listed in the Claude marketplace. It analyses capital gains distribution exposure for a saved portfolio, household or model, using Advisor Center analytics. The output is a single section rendered inline in the chat, and the listing says it includes estimate status and distribution cut-offs.